Farid's proposal (SEP) for the Model Context Protocol (MCP) was just accepted. He tells his team that it will ship in the next release and plans to finish the specification text and conformance work during the bug-fixing period.

MCP SEP-3398 (Release Cycle Updates, accepted 2026-10-14) doesn't allow that plan. A release-bound SEP must be Final and merged at soft freeze; acceptance alone is not enough. The rule gives SDK maintainers a concrete specification to implement and test, and it keeps unfinished text or conformance work from competing with bug fixes during stabilization.

SDK implementation begins after acceptance, and that early work reduces the risk. Farid does not have to wait for every SDK, though, because implementation in all SDKs is not a condition of finalization. If his SEP isn't Final and merged by soft freeze, it moves to a later cycle.